`result` is the field on `workflow_run.status_ended` that explains the end of a workflow run in Claude Managed Agents (beta): its `type` says how the run ended. The C# and Go SDKs call these `Result` and `Type`. If the run ends in error, `workflow_run.status_ended` is preceded by a `workflow_run.error` event holding the same error. Both events are sent on the session's stream for agents with dynamic workflows turned on.